`compact-2026-01-12` is the beta used for native compaction in the Claude API, the feature that replaces earlier conversation turns with a summary. The beta name is written with hyphens and goes in the `betas` list. The context edit that it accompanies has a differently spelled type, `compact_20260112`, with one underscore and an unbroken date, and that string goes in the `edits` list of `context_management`. In Python the two appear side by side:

```python
betas=["compact-2026-01-12"],
context_management={
    "edits": [
        {
            "type": "compact_20260112",
            "trigger": {"type": "input_tokens", "value": 180_000},
        }
    ]
},
```